An operations lead notices that a share of the records his team sends to the Claude API are corrupted. He wonders whether an early exit for those cases saves enough to justify a code change.

The Claude Cookbook cost optimization guide, published in August 2026, measured this with its default Opus model on a corrupted claim record and `max_tokens=4096`. With no early exit, the call generated 2,890 output tokens and cost $0.1281. The second call used a stop-sequence sentinel: the system prompt told the model to emit `<CANNOT_REVIEW>` immediately for a malformed or unparseable record, and the request set `stop_sequences=["<CANNOT_REVIEW>"]` so that generation halted when the string appeared. That call generated 13 output tokens and cost $0.0564, which was 56% cheaper. Both calls still sent roughly 11,200 input tokens.

His team needs the same two changes: one prompt instruction and one request parameter.